**Q: The card says "Your organization's launcher didn't start Claude Code", but I've maintained this launcher for a while and it does run Claude Code, just an old pinned copy. Why does Claude Desktop on 3P claim otherwise?**

An old copy can produce exactly this card. A much older Claude Code version can exit at once because it doesn't recognize an option that Claude Desktop on 3P passes. Claude Desktop then shows `Your organization's launcher didn't start Claude Code`, and the Code session doesn't start.

A version that isn't accepted but does manage to start gets a different card, `Your organization's launcher started a different Claude Code version`. To address yours, have the corporate launcher run the Claude Code engine at the path Claude Desktop passes rather than its pinned copy.